"Appropriate count" is one of the question-design best practices in the interactive-commands reference of the plugin-dev plugin's command-development skill (anthropics/claude-plugins-official). It covers AskUserQuestion, the tool through which Claude Code slash commands ask users multiple-choice questions, and it sets two ranges: 2-4 options for each question and 1-4 questions for each call to the tool. The same reference advises against overwhelming the user with too many choices.